**What exactly gets checked about MCP at the moment I create a Managed Agents session? I want to know which errors to catch right there.**

Two MCP-related conditions make session creation fail in Claude Managed Agents (beta). First, each declared Model Context Protocol (MCP) server's host is compared with the environment's networking, and under `limited` networking a host that isn't allowed produces a 400 error. Second, creation fails when the agent has MCP servers and your organization has turned off the MCP connector.

Creation does not test whether the servers can be reached or whether the vault credentials work. An offline server or a rejected token doesn't block the session from starting; those problems arrive later as `session.error` events on the running session.